**Runbook: updating cost estimates when a chat endpoint gets its first tool**

Until now, this endpoint sent plain messages to the Claude API. A request with no `tools` and a tool choice of `none` uses 0 additional system prompt tokens. Adding one client-side tool, an order lookup, changes the estimate in four steps.

**1. Add the automatic system prompt.** Once `tools` holds at least one tool, the API inserts a special system prompt that enables tool use and bills it alongside normal input and output tokens. The size varies with the model and with whether `tool_choice` is `auto`/`none` or `any`/`tool`. This endpoint uses `auto`, which shares its count with `none`:

- **Claude Opus:** 285 tokens (5.6), 286 (5.5 and 5), 290 (4.8), 675 (4.7), 497 (4.6), 496 (4.5), 313 (4.1 and 4)
- **Claude Sonnet:** 285 tokens (5.6), 286 (5.5), 354 (5), 497 (4.6), 496 (4.5), 313 (4)
- **Claude Haiku:** 286 tokens (5.5), 496 (4.5)

Setting `none` while still sending a tool does not remove this prompt.

**2. Add the definition.** The tool's name, description and schema are input tokens, separate from the figures above.

**3. Add the exchange.** The `tool_use` content blocks that appear in responses and requests are billable, and so are the `tool_result` blocks sent in requests. Returning a full order history costs more than returning one status line.

**4. Check for a usage fee.** A client-side tool has none: the request is priced like any other, by input tokens (including `tools`) and output tokens. Revisit this step if a server-side tool joins later, since those can bring usage-based charges, such as web search's fee per search.